n8n's AI Workflow Builder changed after launch into a multi-agent system, in which specialized agents manage different parts of the workflow creation process. The n8n team's prompts also became heavily tailored to Claude Sonnet 4.5. According to the Claude customer case study on n8n, early experiments with a code-based approach, where Claude generates code rather than making tool calls, had shown promising results with more capable models.